A server monitoring agent often calls several tools in a row before answering an on-call engineer. Its developer wants old reasoning removed between questions, yet fears that each tool reply sent back to Claude will wipe the reasoning for the diagnosis still underway.

Thinking block clearing draws the line where he needs it. This is the `clear_thinking_20251015` strategy of context editing on the Claude API (beta, header `context-management-2025-06-27`), and its `keep` option counts assistant turns. A user message made up solely of `tool_result` blocks continues the turn in progress. Any other user message, such as the engineer's next question, begins a new turn.

With a `thinking_turns` value of 1, the tool loop stays within the one kept turn. When a request ends with a message that starts a new turn, thinking from every earlier assistant turn is cleared. The edit in Python:

```python
{
    "type": "clear_thinking_20251015",
    "keep": {"type": "thinking_turns", "value": 1},
}
```